**Recovering a download that fails between listing and fetching**

An export job lists a project's files, then gets a 404 when it requests one of them from the Claude Compliance API. If the Claude Enterprise project is in the new projects experience (`is_coordinated` is `true`), a save in between can explain it, since every save gives the file a fresh ID and the old one then answers 404. The file may still exist, so the job shouldn't record it as deleted on that evidence. The current ID comes from a new call to List project attachments.